**Claude sent several computer actions in one turn and one failed. In my hand-written loop, what do I return for the remaining ones?**

Answer each skipped computer call with this exact text:

```
Not executed: an earlier computer action in this turn failed.
```

That matches the tool runner, the agentic loop in the Claude Python and TypeScript SDKs, when it runs the beta computer toolset (`BetaAbstractComputerToolset20260801`). After a computer call fails, the runner replies to the later computer calls of the same turn with that sentence. If you use the runner, this happens for you, and in your own loop it's your job. Don't reuse the sentence for the browser toolset, because skipped browser calls get a different text.